**Same disk, different conversations**

Picture three agents in one Claude Managed Agents (beta) session working on a repository. All three see the same directory tree, because a multiagent session gives the coordinator and its subagents a single container and filesystem. What each agent has said and read stays in that agent's own history and is not pooled with the others. The unit that provides this isolation is the thread, one separate event stream per agent.